**Q: I'm building my first MCP server, and it needs the user to approve access to their GitHub repos. What do I actually send to kick that off?**

Send an `elicitation/create` request in URL mode, which directs the user to an external page instead of collecting data through the client. MCP proposal SEP-1036 (created 2025-07-22) gives this OAuth example:

```json
{
  "jsonrpc": "2.0",
  "id": 3,
  "method": "elicitation/create",
  "params": {
    "mode": "url",
    "elicitationId": "550e8400-e29b-41d4-a716-446655440000",
    "url": "https://github.com/login/oauth/authorize?client_id=abc123&state=xyz789&scope=repo",
    "message": "Please authorize access to your GitHub repositories to continue."
  }
}
```

The `url` is where the user goes, `message` tells them why, and `elicitationId` uniquely identifies this elicitation. SEP-1036 is Final and records the design as accepted, so later changes appear only in the current MCP specification and its changelog.